An IT administrator hears from two developers whose Claude Code cost figures seem to behave differently on their machines. One of them also has a question about a charge on the account.

Claude Code regularly receives updates that may change how features work, including cost reporting, so the first step is comparing versions. Each developer runs:

```bash
claude --version
```

A version gap can explain the difference. For example, the session totals in `/usage` reset when `/clear` starts a new session, but before v2.1.211 they kept accumulating across `/clear` for the lifetime of the Claude Code process.

The charge is a separate matter, and billing questions about an account go to Anthropic support. The article at https://support.claude.com/en/articles/9015913-how-to-get-support gives the steps and explains who can reach a human agent on each plan.